**How do I make my NDA review in Claude repeatable? What do I type?**

Stay in the chat where you did the review and ask Claude to save it as a skill, which is a stored workflow that Claude can run again. A message like this one works:

```
Save the way you did this review as a skill named nda-first-review, so any reviewer on my team can run it on a new NDA. Keep every step and its order. The skill must never send, sign, or forward anything.
```

That message turns the conversation into a repeatable skill called `nda-first-review`. Save the skill when Claude finishes. If skills are off for you, keep your first message and reuse it instead.